`test-results.json`, the contract file in anthropics/cwc-long-running-agents, is written by the builder agent in the example loop. The verify-gate hook requires the builder to read an evidence file before each write, and the evaluator subagent returns its verdict separately. A contract showing every feature as true therefore records what the builder wrote. The README says to have the wrapper write the contract on `PASS` instead if "all true" should mean "independently confirmed."